**Where the model and prompt are declared**

A developer writing a pull-request helper begins with the call that starts a run and looks for a place to put the model name and instructions. He has defined nothing beforehand.

With Managed Agents on Claude Platform, a session needs an agent that already exists, so the flow always starts with `client.beta.agents.create()` in the Python SDK (beta namespace). The `model`, `system` and `tools` settings are placed on the agent object:

```python
agent = client.beta.agents.create(
    name="Code Reviewer",
    model="claude-opus-5-6",
    system="You are a senior code reviewer.",
    tools=[{
        "type": "agent_toolset_20260401",
        "default_config": {"permission_policy": {"type": "auto"}},
        "configs": [
            {"name": "web_fetch", "enabled": False},
            {"name": "web_search", "enabled": False},
        ],
    }],
)
```

Only after this step does he call `client.beta.sessions.create`, handing it `agent=agent.id` along with an environment ID. He runs the agent creation once during setup and stores the ID for later sessions.